Code Mode, the experimental Claude Code feature in which Claude makes tool calls from JavaScript, has version requirements tied to telemetry settings. Using it with feature-flag fetching off requires Claude Code v2.1.329 or later. The same v2.1.329 minimum applies when OpenTelemetry events and metrics are on. Using Code Mode with tracing on requires v2.1.333 or later.